**Finding the isolation toggle before a Code tab session**

To run a Claude Desktop Code tab session in an isolated copy of a Git repository, first check your layout. A checkbox next to the branch name, above the prompt box, means you have the earlier layout; that checkbox is labeled **worktree**. On the current layout, look under the prompt box for **Worktree**. If you use a third-party provider, your prompt box isn't centered in the window, and that row offers the project folder control but no such option, open the project folder control, where **Worktree** can be switched on.